In a public library's catalog agent, Claude calls tools to look up holds and due dates. Between tool calls, the backend rebuilds the assistant turn from a list of approved block types. The list covers text, tool calls and `thinking`, and the code also skips any block that looks empty. Some requests now come back as a 400 `invalid_request_error`.

With tool use on the Claude API, each `thinking` and `redacted_thinking` block from the assistant turn has to be sent back exactly as it was received. That includes blocks whose `thinking` field is empty. When the thinking blocks in a request don't match what the API returned, the request can be rejected.

The library's code has two bugs: `redacted_thinking` is missing from its list of types, and the emptiness check throws out blocks that must stay. A type filter needs both `thinking` and `redacted_thinking`.